A community manager named Owen hosts live Q&A calls and cares mostly about the audience: getting a batch of people signed up, labeling them, looking up individuals and reading back what was typed during the call. He asks which parts of the webinar plugin deal with that.

The Livestorm plugin's Claude marketplace listing includes these eight tools for people, tags and chat:

```
livestorm_bulk_register_people
livestorm_assign_tag
livestorm_get_person
livestorm_list_people
livestorm_get_event_person
livestorm_list_event_people
livestorm_get_session_person
livestorm_list_chat_messages
```

Going by the names, `livestorm_bulk_register_people` fits his batch signups, `livestorm_assign_tag` his labels, and `livestorm_list_chat_messages` the chat. The person tools come in general, event-level and session-level forms. The listing pairs this area with example prompts such as registering 50 signups for Thursday's product webinar.